Launch Radar, the launch-triage Managed Agent template in anthropics/claude-for-legal, typically runs as a weekly scan with a 4–6 week horizon, and its default is weekly / 6 weeks. It also handles on-demand single-ticket triage when a product manager asks the product counsel "is this a problem?" The two timing settings live in different places: the cadence is configured in the user's scheduler (cron, Temporal, Airflow, EventBridge), not inside the agent, and the horizon is passed in the steering event.